**Value formats for List User Activity filters**

`filter[]` entries on the Claude API's beta endpoint `GET /v1/organizations/analytics/users` (Claude Enterprise, `read:analytics` scope) take a different value form per dimension:

- `project_id` takes a tagged project id, `claude_proj_...`.
- `user_id` takes a tagged user id, `user_...`.
- `rbac_group_id` takes the tagged id, `rbac_group_...`, or a bare group UUID.

A tagged id is one that begins with its type prefix. The `rbac_group_id` filter uses time-of-usage attribution, meaning it matches users who held the group at any point during each covered UTC day.